**Worked example: tracing "What is 2 + 3?" through a manual tool loop in Go**

This trace follows one tool call through the Anthropic Go SDK (`github.com/anthropics/anthropic-sdk-go/v2`), in a loop where your code runs the tool.

The `add` tool is declared with a map schema, with no struct tags involved, and wrapped in the union type that `Tools` requires:

```go
addTool := anthropic.ToolParam{
    Name:        "add",
    Description: anthropic.String("Add two integers"),
    InputSchema: anthropic.ToolInputSchemaParam{
        Properties: map[string]any{
            "a": map[string]any{"type": "integer"},
            "b": map[string]any{"type": "integer"},
        },
    },
}
tools := []anthropic.ToolUnionParam{{OfTool: &addTool}}
```

Suppose the response stops with `tool_use` and contains one call with the input `{"a": 2, "b": 3}`. After the response has been appended to `messages`, the code walks `resp.Content`. Its elements are flattened `ContentBlockUnion` structs, so `AsAny()` is what reveals the call as an `anthropic.ToolUseBlock`.

Struct tags do appear at this stage, but only `json` tags for decoding. The `block.Input` field holds an unparsed `json.RawMessage`, and the raw JSON for `json.Unmarshal` comes from `variant.JSON.Input.Raw()`.

```go
toolResults := []anthropic.ContentBlockParamUnion{}
for _, block := range resp.Content {
    switch variant := block.AsAny().(type) {
    case anthropic.ToolUseBlock:
        var in struct {
            A int `json:"a"`
            B int `json:"b"`
        }
        if err := json.Unmarshal([]byte(variant.JSON.Input.Raw()), &in); err != nil {
            log.Fatal(err)
        }
        toolResults = append(toolResults, anthropic.NewToolResultBlock(
            block.ID, fmt.Sprintf("%d", in.A+in.B), false))
    }
}
if len(toolResults) == 0 {
    break
}
messages = append(messages, anthropic.NewUserMessage(toolResults...))
```

With that input, `in.A` is 2, `in.B` is 3, and the result content is the string `"5"`. Had the response held two calls, both results would share this single user message.